**`CLAUDE_CODE_WARN_MEMORY_FREE_GIB` in Claude Code**

`CLAUDE_CODE_WARN_MEMORY_FREE_GIB` is an environment variable for Claude Code v2.1.304 or later on Linux and WSL. Give it a whole number of GiB, and Claude Code sends Claude a system reminder when available memory drops under that figure. The reminder states how much memory is available.

```bash
export CLAUDE_CODE_WARN_MEMORY_FREE_GIB="4"
claude
```

No reminder is sent when the variable is unset, set to `0`, or written as anything other than plain digits. Export it in the environment that launches Claude Code, because a copy placed in a settings file's `env` block is ignored.